Suppose a teammate invited two outside people to a Claude artifact and then left the organization, or lost the ability to edit that artifact. The person who had already accepted can still open it, and that lasts until someone removes them. The person who hadn't accepted yet finds that the invitation no longer works. This is how artifact email invitations, a beta feature of Pro, Max, Ultra, Team, and Enterprise plans, treat pending and accepted invitations after the sender's access changes.